**Hi! I run a household Q&A helper on Claude Opus 5 through the Claude API. Medicine isn't our topic, but dose questions could slip in. Can I just write "be careful with kids' doses" in my own words?**

Use Anthropic's medication dosing block instead of a paraphrase. It's a section wrapped in `<medical_guidance>` tags that goes in your system prompt, and it's recommended whenever people might ask your application about medicine doses. Its job is to make Claude take a child's over-the-counter dose from the product's label rather than from memory.

Two conditions matter. Pick the version written for the model you call, because the wording varies between models, and copy it exactly as written. With web search, Claude Opus 5 then checks the label before answering. Without it, Claude refers the person to the label's dosing chart, a pharmacist or the child's doctor.